The personal-data file of Anthropic's small-business plugin, `small-business/shared/personal-data.md`, keeps a list of never-reproduced fields, such as Social Security numbers, dates of birth and full card numbers. These fields must not appear in any output. The file names the places it means: chat, an HTML artifact, a Notion or Canva page, a spreadsheet, a CRM note, a draft email and a log line.